The precedence chain for feature access on Claude Enterprise plans has four levels, and the most restrictive level wins. In order, they are platform-level overrides set by Anthropic as part of the contract, the organization-level setting toggled by an Owner or Primary Owner, the permissions in a member's custom roles, and the user-level setting that the member controls. The chain applies to capabilities such as chat or web search, and admin permissions fall outside it.